Kwame's document-processing agent reads every file in a workflow folder as soon as that workflow starts, including a long reference table and helper scripts that most jobs never touch. His context fills up quickly.

Agent Skills, the open standard built on skill directories with a `SKILL.md` file, treats those files as resources, the third tier of its progressive disclosure loading strategy. Resources are a skill's scripts, references and assets. They load only when the skill's instructions, the `SKILL.md` body, reference them, and the model loads them individually as needed.

Take a `pdf-processing` skill that contains `scripts/extract.py`. Activating the skill loads the `SKILL.md` body, while the script waits until those instructions point to it and the model needs it. The token cost of this tier varies, so Kwame has no fixed figure to plan around.